**Channel removal and the data it takes along**

Channel removal in Claude Tag does more than take a Slack channel off a list. Claude Tag is Claude acting as a Slack teammate, and a channel has sessions and memory associated with it. The removal deletes both, and there is no undo. Claude Enterprise organizations that automate channel management with the beta Claude Tag API should confirm that the sessions and memory are no longer wanted before removing anything.